**Fetching a session resource through an AWS host**

Moving a Managed Agents session resource lookup from the direct Claude API to AWS changes the host from `api.anthropic.com` to `aws-external-anthropic.$AWS_REGION.api.aws`, along with the authentication. The version and beta headers stay as they were:

```bash
https://aws-external-anthropic.$AWS_REGION.api.aws/v1/sessions/$SESSION_ID/resources/$RESOURCE_ID \
    -H 'anthropic-version: 2026-10-21' \
    -H 'anthropic-beta: managed-agents-2026-04-01'
```

That address is where Claude Platform on AWS serves the beta Get Session Resource endpoint.